**Worked example: catching a burst of Security posture attestation changes**

An organization stores Security posture activities from the Claude Platform Compliance API Activity Feed in its security information and event management (SIEM) system. It wants an alert when one person makes more attestation changes in a short time than is usual. It starts from this sample query, which is in no particular query language:

```sql
type == "org_security_control_attestation_updated"
AND actor.type == "user_actor"
| group by organization_uuid, actor.user_id over a sliding 1 hour of created_at
| where count(distinct id) >= 10
```

The threshold of 10 and the 1-hour window are only examples, and each organization picks both from its own activity. This one keeps them.

Suppose one user makes ten changes within an hour. Nine reach the SIEM promptly, and one of those is stored twice. Activities are deduplicated by `id` before counting, so the group holds nine and stays below the threshold.

The tenth activity arrives late. If the rule counted only what was stored since its previous run, it would see a single change and stay silent. The rule instead counts over every stored activity. The late one joins the nine stored earlier, and the total reaches ten.

An alert goes out because the group now contains an activity stored since the rule's last run. On the next run, with nothing new in that group, the condition is not met and no alert follows.

The sliding window uses `created_at` on purpose. Counting that way measures the pace at which the person worked, while a window on storage time would measure the pace of ingestion.